The Compliance API is enabled for a Claude Enterprise organization by its primary owner, on the API settings page in claude.ai (**API** under **Organization settings**). When the parent organization is enrolled in Centralized Management, a parent organization owner does it at `admin.claude.com/api-keys` instead. The setting takes hold at the parent organization and cascades to all linked organizations (the workload organizations beneath the parent), whether they are claude.ai or Claude Console organizations.